A term of 10+ years, or a perpetual term with no trade secret justification, is enough on its own to mark an NDA as having significant issues. So is an embedded non-solicitation or non-compete provision, an exclusivity or standstill provision without appropriate business context, or the absence of critical carveouts (exclusions from confidentiality), above all independent development or legal compulsion. A one-way agreement where mutual is required, or one facing the wrong direction, counts as well. The triage-nda skill in Anthropic's legal plugin labels each such agreement RED.